Nadia wrote her own agent runner for a library's patron assistant. It sends one fixed system prompt and has no way to pull in extra instructions only when a question calls for them, yet she now has several instruction packs to offer.

The fold step of Anthropic's single-agent-loop-kit covers this case. A fold turns a subagent's knowledge into a skill and puts it where the main agent loads skills from. If the harness, the code that runs the agent, has no way to load skills on demand, the step adds one in two parts. The system prompt lists each skill's name and description, and the agent gets a `load_skill` tool that returns the skill's body.

The kit's `templates/skill_loader.py` shows this in about forty lines. With it, Nadia's agent sees the short descriptions up front and fetches a full body when it decides to load that skill.